A local newsroom's fact-checking agent uses an archive server whose tools include one that fetches old articles by link. The developer wants to restrict that tool to certain sites, the way the built-in web tools can be restricted, and to require approval for another tool. In Claude Managed Agents only the second wish fits. An entry in the `configs` array of an `mcp_toolset`, the tool entry for an MCP (Model Context Protocol) server, takes just `name`, `enabled` and `permission_policy`:

```json
{
  "type": "mcp_toolset",
  "mcp_server_name": "archive",
  "configs": [
    {
      "name": "flag_article",
      "enabled": true,
      "permission_policy": { "type": "always_ask" }
    }
  ]
}
```

There is no `type` field on the entry itself. The web settings that `web_search` and `web_fetch` accept in the agent toolset, such as `allowed_domains` and `blocked_domains`, are not available there either. The `name` is the bare tool name that the server reports.